One long streamed reply in a grant proposal editor changed hands twice, leaving two handover markers. The cleanup code that prepares history for the next turn split the reply at the first marker, which is the wrong one.

With Claude API server-side fallback (beta header `server-side-fallback-2026-07-01`), a `fallback` block marks each handover between models, and the last one is the dividing line. Every block after it goes back unchanged. Blocks before it are filtered by type: keep `text`, keep each `fallback` block in place, and keep `server_tool_use` only with its result. Leave out `tool_use` (sending no `tool_result` for it), `thinking`, `redacted_thinking` and `connector_text`.

The filter matters only after a refusal partway through a stream, since that is when other blocks precede the last `fallback` block. Requests that enable Resumable Messages follow different rules for which blocks stay in `content`.